Someone building a multi-agent system on Claude often needs to watch the order of tool calls between agents before adding real work. A stripped-down example serves that need: agents that message each other and subagent handling, with nothing domain-specific to obscure which tool fired when. A developer's own task and tools are meant to be added afterward. The example built this way, in Python, is the async multi-agent orchestration recipe in the Claude Cookbook.